**Do volunteers and speakers have to follow the Code with Claude rules, or is it just ticket holders?**

It is everyone. The Code with Claude 2026 Code of Conduct requires all attendees, speakers, sponsors and volunteers to agree to abide by it, and Anthropic enforces it throughout the conference. The document covers the conference in San Francisco, London and Tokyo. It also forms part of the Code with Claude Terms & Conditions, so any capitalized term that the Code of Conduct leaves undefined takes the meaning given to it in those Terms & Conditions.